While reviewing a quoting workflow, a business systems analyst needs to map what information passes from one stage to the next and where those formats are defined.

The `rfq-to-quote` skill in Anthropic's Claude for Manufacturing plugin, which chains several skills from customer inquiry to drafted quote, relies on two contract files in the plugin's shared folder. From the skill's directory they are reached as:

```
../../shared/contracts/intake-form.md
../../shared/contracts/geometry-estimate.md
```

The first, `shared/contracts/intake-form.md`, defines the handoff, including the fields `geometry_path`, `bid_decision_state` and `inquiry_state`. The second, `shared/contracts/geometry-estimate.md`, defines the output of step 7, the design step that builds an internal estimating model, and spells out what Gate 3 moves. Gate 3 is the estimator's approval of that design work.

So the analyst reads the intake form contract for the handoff fields and the geometry estimate contract for the design step's result.